**What is a fallback credit token tied to on Amazon Bedrock?**

*I'm moving our Claude refusal retries to Bedrock. I went looking for the workspace that the token would belong to and can't find one. What am I missing?*

There is no workspace to find. Amazon Bedrock, including bedrock-runtime, has no workspaces, and neither does Claude Models on Google Cloud (Google managed). On these platforms the fallback credit token, which a retry redeems after a refusal, is bound to your caller identity instead. In practice, send the retry with the same credentials as the refused request. Fallback credit is in beta on both platforms, under the header `fallback-credit-2026-07-01`.